The `dangerouslyAllowBrowser` option enables browser support in the Anthropic TypeScript SDK client, but it does not override organization or workspace settings on the Claude API.

```typescript
const client = new Anthropic({ dangerouslyAllowBrowser: true });
```

With this configuration, a request sent from a browser can still be rejected. Some organization and workspace settings block browser requests with a 401 error, and zero data retention (ZDR) is one example of such a setting.